**I never touched an existing tool's definition, yet my replayed thinking was invalidated with `tool_set_changed`. What does the API object to?**

It objects to the membership of the tool list. In the Claude API's preserved-thinking prefix check, which compares the conversation ahead of each replayed `thinking` block on models such as Claude Fable 5.1, `tool_set_changed` means that a plain tool was added to the list or removed from it mid-conversation.

The effect matches that of editing a tool's definition: thinking blocks minted before the change become invalid. Check for code that includes or omits a tool depending on the state of the conversation. A new order of the same tools is not the cause, because reordering is allowed. To change what is available mid-conversation, add or withdraw tools by reference.